The Message Batches API, Claude Platform's interface for asynchronous bulk processing of Messages requests, is priced at a 50 percent discount relative to standard API prices. The reduction covers all usage in a batch. Input tokens, output tokens, and any special tokens are each billed at the discounted rate.